**What has to be true for a Claude Code session on a laptop to get captured for the Compliance API?**

Two conditions apply to local sessions, the ones that run on a user's machine. The Compliance API must be enabled for your organization, and the user must be signed in with their Claude Enterprise account. How Claude Code authenticates decides a lot here. The session endpoints leave out sessions authenticated with a Claude Console Developer API key, and sessions run through a third-party cloud platform such as Amazon Bedrock, Claude Models on Google Cloud (Google managed), or Microsoft Foundry. Local sessions under zero data retention (ZDR) are also excluded.